The participant join flow in the Zoom Meeting SDK React Native wrapper consists of two calls, as laid out by the Zoom plugin for Claude in Anthropic's knowledge-work-plugins repository:

```
initSDK(jwtToken)
joinMeeting(meetingNumber, password)
```

`initSDK` comes first and takes `jwtToken`, the Meeting SDK JWT used for SDK authorization. `joinMeeting` follows and takes the meeting number and the password.